`"compaction"` is the `stop_reason` value that the Claude API returns when on-demand compaction has worked. On-demand compaction is the beta `compact-2026-09-04`, in which a request carrying `"compaction": {"type": "summarize"}` asks the server to summarize its messages. The content of such a response is one signed `compaction` block, and no text, thinking or tool call accompanies it. Any other `stop_reason` on a compaction request means that no block was produced.